# Adoption checklist for Claude Managed Agents cloud environments

An environment in Claude Managed Agents describes the sandbox where an agent runs. Work through these items before building on the `type: cloud` kind.

**Release status**
- [ ] The team knows that Managed Agents is a beta feature, identified by the beta header `managed-agents-2026-04-01`.
- [ ] The target platform is one of the three that carry the beta: Claude Platform on AWS, Claude Models on Google Cloud (Anthropic managed), or the Claude API.

**Data retention**
- [ ] The design treats sessions as stateful resources. A transcript remains stored until you delete it.
- [ ] Nobody assumes zero data retention (ZDR). Managed Agents is ineligible for it, and the only exception is self-hosted Managed Agents under Legacy ZDR, which does not describe a cloud environment.

**Network access**
- [ ] The environment uses `limited` networking with an explicit `allowed_hosts` list, which is the recommended setup.
- [ ] Every host and flag corresponds to something the agent requires, following least privilege.
- [ ] A recurring audit of the allowed hosts is scheduled.

The Python SDK call below shows the recommended shape for an agent that calls one API, uses MCP servers configured on the agent, and needs package registries:

```python
environment = client.beta.environments.create(
    name="api-access",
    config={
        "type": "cloud",
        "networking": {
            "type": "limited",
            "allowed_hosts": ["api.example.com"],
            "allow_mcp_servers": True,
            "allow_package_managers": True,
        },
    },
)
```

An agent with no use for MCP servers or registries can leave those two flags out, since both default to `false`.